**Getting an accurate object count from an image**

An accurate count from a photo is more likely when Claude is asked to count twice in two different ways. On the first pass, Claude picks out each unique object individually and gives it a number. On the second, it checks the result by another method, for instance starting at the bottom-left corner and moving row by row from left to right. This identify-then-verify method is the structured approach that the Claude Academy course "Claude with Amazon Bedrock" recommends over simply asking "How many marbles are in this image?"